# Three boundaries around a Code session in Claude Desktop v6.6395.0

A Code session in Claude Desktop reads files, runs shell commands and shows preview pages. Release v6.6395.0 (2026-11-17) adjusted a boundary around each of these activities. One was loosened and two were tightened.

**Reading files: one exception added.** In third-party deployments, `allowedWorkspaceFolders` lists the folders that are allowed. A session can save a long tool result to a file outside those folders. The release let Claude open such a file with the Read tool in local Code sessions, provided that its own session saved the result.

**Shell commands: new symlinks quarantined.** A cleanup step now follows each sandboxed shell command. Any symlink that appeared in a repository's `.git` folder during the session gets the name `.<name>.claude-sandbox-quarantine-<id>`. Two conditions lead to deletion instead of renaming: a full disk, or a name that is too long. A person who needs the symlink renames it back once no session is using the repository.

**Preview pages: host list enforced.** In third-party deployments, Code-tab preview pages began obeying `coworkEgressAllowedHosts` whenever `builtinBrowserEnabled` is off, which is its default. The outcome depends on the list:

- An unset list changes nothing.
- A list other than `*` stops content from unlisted hosts, and a notice explains it.
- An empty list counts as a list other than `*`, so it also stops that content.
- Loopback addresses load in every case.